**New admin here. People say they can see which teammates are looking at the same Claude artifact. What feature is that, and where do I control it?**

That's Artifact presence. It shows users who else in their organization has an artifact open, along with live activity in it. You turn it on or off in Organization settings > Artifacts.

Nobody had to enable it for your teammates to see it, because it's on by default on both Claude Team and Enterprise plans. It only applies while Artifacts itself, the setting that lets users create and share artifacts, is on for your organization.